An older SDK or an endpoint error can leave a developer unable to list a Claude Managed Agents (beta) session's files by `scope_id`. Text outputs can still be recovered through the conversation: the agent opens the files in `/mnt/session/outputs/` with its `read` tool and streams their bodies as `agent.message` text. The developer triggers this by sending another `user.message` with that request. Non-text files cannot be retrieved this way and output tokens are spent, so the session-scoped Files API list remains the main route.